Promptable offerings on Claude Platform do not all return the same kind of output. A coding assistant gives code and explanations when end customers describe any feature, fix, or script. A video generator gives a video of whatever scene they described. An open-ended drafting tool gives text on any subject they steer it to, as they request a document and then direct edits to any part of it. Promptable is one of two classes for offerings, alongside non-promptable, and all three products are typical examples of it.